Improving a lead compound often involves studying how its structure relates to its activity, known as SAR analysis. A chemist might give Claude the SMILES structure `CC(=O)Oc1ccccc1C(=O)O` and ask for similar compounds with their bioactivity against cyclooxygenase, or check whether aspirin passes Lipinski's Rule of Five. The chemist might also type "Find structural analogs of imatinib with similarity > 85% and compare their target selectivity profiles". Compound optimization requests like these run on Claude's ChEMBL connector.